The Claap plugin in the Claude marketplace includes a group of tools whose names start with `create_`, which Claude uses to make new items:

```
create_admin_automation
create_company_field
create_company_view
create_contact
create_contact_view
create_deal_field
create_deal_view
create_recording_field
create_recording_view
```

Going by the names, the field tools cover companies, deals and recordings, while the view tools cover companies, contacts, deals and recordings. The other two create a contact and an admin automation.